# Questions and Answers: Plan-Included Claude API Credits

**Which Claude plans come with credits for the Claude API?**
Max, Ultra and Team plans each include monthly API credits.

**How does a subscriber get them?**
The subscriber links a Claude Console organization to the plan, which is how the credits are claimed.

**Can they fund Claude Code sessions or extra usage in the Claude apps?**
No. Monthly API credits are unusable in Claude Code and in the Claude apps, extra usage included. They also cannot cover Claude usage in third-party apps when that usage is billed through linked billing.

**The organization has bought credits too. Which balance shrinks first?**
The monthly credits do, for any usage they cover. Purchased credits are spent only after them.

**Do leftover monthly credits carry into the next cycle?**
They do not. Whatever is unused expires when the billing cycle ends.

**What happens for an organization that is invoiced through Anthropic sales?**
Usage that goes beyond the monthly credits is billed as usual.

**What does being invoiced mean?**
Monthly invoicing is the alternative to buying credits upfront. The Console organization is billed in arrears, after the usage has happened. It applies only to organizations whose invoicing arrangement was set up through Anthropic's Sales team.

**Who handles a request to move to invoicing?**
The Sales team handles it, and the same team is the contact for organizations that need custom rate limits or hands-on support.